Page comments in a Cowork project let a user request a change on one page of a PDF, Word document or PowerPoint presentation that Claude made in a thread. They need an organization that deploys Claude Desktop with its own model provider and has turned on the project coordinator. Open the file, click the page and describe the change. Word documents open as text, so select **Layout** first. If the organization uses its own model provider without the project coordinator, **Files** in a project on the computer shows the pages of Word, Excel and PowerPoint files once Claude's workspace is set up there.